**A credential script ran with no question asked**

Marcus typed an install command in a Claude Code session, and the plugin's token script was displayed only after it had run. He had expected to approve it first.

On Claude Code v2.1.339 or later, typing `/plugin install` in certain forms runs the plugin's `headersHelper` command (which prints HTTP headers for an archive download) or its `command` source without a prompt, and shows it afterward. The forms are:

* `<plugin>@<marketplace>`, typed or picked from the command's suggestion list, for the official marketplace or one declared in user settings, a `--settings` file, or managed settings
* a git address such as `owner/repo`, alone or after `--marketplace`

Marcus's marketplace was declared in his user settings, so this ran directly:

```
/plugin install code-formatter@your-marketplace
```

To review a `headersHelper` command first, he can install from the plugin's own view in `/plugin` or with `claude plugin install`.